**Design note: the sandbox namespace in self-hosted Claude Managed Agents on Kubernetes**

In a Kubernetes install of self-hosted Claude Managed Agents, agent tools execute in the namespace `cma`, which the `cma-sandboxes` Helm chart fills. A dispatcher there asks the server for work by polling and assigns every session its own sandbox pod. A worker in that pod runs the shell and file tools. Three setup steps concern this namespace.

**Pod security.** The namespace is labeled for `restricted` enforcement, exactly like the server's namespace `cma-server`:

```bash
kubectl create namespace cma
kubectl label namespace cma pod-security.kubernetes.io/enforce=restricted pod-security.kubernetes.io/enforce-version=latest
```

**Trust in the dispatcher.** The dispatcher serves a certificate that sandboxes trust. It uses an EC P-384 key and is valid for 825 days:

```bash
(umask 077 && openssl req -x509 -newkey ec -pkeyopt ec_paramgen_curve:P-384 -pkeyopt ec_param_enc:named_curve -nodes -days 825 \
  -subj "/CN=cma-dispatcher.cma.svc" \
  -addext "subjectAltName=DNS:cma-dispatcher.cma.svc,DNS:cma-dispatcher.cma.svc.cluster.local" \
  -keyout tls.key -out tls.crt)
kubectl -n cma create secret tls cma-dispatcher-tls --cert=tls.crt --key=tls.key --dry-run=client -o yaml | kubectl apply -f - &&
kubectl -n cma create configmap cma-dispatcher-ca --from-file=ca.crt=tls.crt --dry-run=client -o yaml | kubectl apply -f - && rm -f tls.key
```

The certificate and key go into the Secret `cma-dispatcher-tls`, the certificate also goes into the ConfigMap `cma-dispatcher-ca` as `ca.crt`, and the local key file is removed.

**Egress to the cluster API.** When sandboxes are allowed onto the public internet, the cluster's API endpoint is within their reach too, because it usually has a public address. List that address under `egress.clusterCIDRs` in the sandboxes chart's values to block it. On Google Kubernetes Engine, this command prints it, with your cluster's name in place of `my-cluster`:

```bash
gcloud container clusters describe my-cluster --format 'value(endpoint)'
```